**Message threads are append-only**

A message thread (beta) is a conversation that the Claude Messages API keeps on the server for a short time, and it only grows at the end. Each response `id` can be continued once. For that reason, `previous_message_id` in a continue request must be the `id` of the latest response, and the application should update the value it holds after every turn.